# Tracing one slow request through three attempts

Consider this non-streaming call in the Anthropic Python SDK, made through a client with default settings except for a shorter limit on this one request:

```python
from anthropic import Anthropic

client = Anthropic()

client.with_options(timeout=5.0).messages.create(
    max_tokens=1024,
    messages=[{"role": "user", "content": "Hello, Claude"}],
    model="claude-opus-5-6",
)
```

`with_options(...)` replaces a client setting for a single request. Without it, this call would have the default non-streaming timeout of 10 minutes. (Streams have their own default: a stream that has started fails after 5 minutes with no data.)

Suppose the attempts go like this:

| Attempt | Outcome | What the SDK does next |
| --- | --- | --- |
| 1 | 429 Too Many Requests with a `retry-after` header | Waits the time the header gives, then retries |
| 2 | Times out | Waits a short exponential backoff, then retries |
| 3 | Times out | Raises `APITimeoutError` |

Three rows appear because `max_retries` defaults to 2: one original attempt plus two retries. The 429 and the timeout both qualify, along with connection errors, 408, 409 and 5xx responses.

The trace also shows the cost of a timeout that is too short. When a non-streaming request is expected to need more time than the timeout allows, the client ends the connection and retries without having received a response.

Two edits change the trace. `client.with_options(max_retries=5).messages.create(...)` raises the retry count for one call. Passing the option to the constructor changes the default for all requests instead: with `Anthropic(max_retries=0)`, retries are disabled and the table ends after the first row. The `timeout` option works at the same two levels, for example `Anthropic(timeout=20.0)`.